An upload on claude.ai that a Claude Enterprise organization's AI security server refuses doesn't get stored. The checking mechanism leaves little behind either: after the verdict it retains no copy of the file and no copy of the file frame, the data that described the file to the server. Its own records omit the file's name, its label and its content. These rules apply to file checks, the beta feature of Inference hooks that covers some claude.ai uploads.